**Q: Honestly just curious: how would Anthropic ever know how much the self-hosted version of Claude Managed Agents gets used, when customers run it on their own machines?**

Two markers on outgoing calls allow a count. The first is the `User-Agent` header, which names the server software and its version and appears on every model call and every request to list models. Anthropic can count from it wherever it arrives, for example on Claude API and Microsoft Foundry calls.

The second is the `cma-server` label, which model calls can carry in the request body as `metadata.user_id`. Because the label is in the body, it remains usable when a proxy has removed the `User-Agent` header: on calls that reach Anthropic, the label still permits counting. Neither marker identifies your deployment by itself.